**Does `tool_use_id` take my record ID?**

*My tool looks up records such as "MUG-7", so I set `tool_use_id` to "MUG-7". And if Claude requests two records in one response, do I send two messages?*

No to both. On the Claude API, `tool_use_id` identifies the call, so it takes the `id` of the `tool_use` block that you're answering: `block.id` in Python. Your record ID is the tool's input, `block.input["id"]`.

All results for one response travel together in a single `"user"` message, one `tool_result` block per call:

```python
results = [
    {
        "type": "tool_result",
        "tool_use_id": block.id,
        "content": RECORDS.get(str(block.input["id"]), "Not found"),
    }
    for block in response.content
    if block.type == "tool_use"
]
messages.append({"role": "user", "content": results})
```

`RECORDS` is a dictionary of your data. Append the whole assistant response before this message.